Drafting a flow for abandoned carts or for the period after a purchase, for use in Wix Automations, is something a Wix Stores merchant can hand to a Claude plugin. The same plugin, its marketplace listing says, handles two further jobs: measuring the lift from popups and planning Wix Bookings cross-sells. These capabilities belong to WiX Stores Sales & CRO - Automations.app.